**Q: If a deployed agent runs by itself with nobody typing, where can I see the instruction it's given? I inherited one from a coworker and have no idea what it was told to do.**

Check the `initial_events` array. In Claude Managed Agents (a Claude API beta), a deployment binds an agent to what it needs to run autonomously, and initial events are part of that. Fetch the deployment with `GET /v1/deployments/{deployment_id}`. In a sample response, the array holds one user message event:

```json
"initial_events": [
  {
    "type": "user.message",
    "content": [
      {"type": "text", "text": "Compile yesterday's orders into report.md."}
    ]
  }
]
```

The event's `type` is `"user.message"`. Its `content` is an array rather than a plain string, and the wording sits in the `text` field of a block with `"type": "text"`.